Shell commands in Cowork (local mode) execute in a virtual machine on the member's own computer, yet the hosts it may contact are set at the organization level, by an Owner. To narrow them to `anthropic.com` and `claude.com` hosts, with the organization's OpenTelemetry collector added when Cowork monitoring is in use, ask an Owner to open **Organization settings > Capabilities** and switch off **Allow network egress** under **Code execution**. Code execution in chat follows the same toggle, while connectors and web search do not.